**Manual mode in `claude -p` and Agent SDK runs**

Manual mode, written `default` in Agent SDK options and in settings, is the permission mode that a `claude -p` run or an Agent SDK run starts in when no permission mode is set. This holds for Claude Code v2.1.302 or later. In these runs, a tool call that needs approval is denied. Four things can approve it instead: an allow rule, a hook, a `canUseTool` callback, or `--permission-prompt-tool`. A permission mode is the setting that decides which actions Claude can take without asking first.